The Anthropic bill is the reference for invoice-accurate Claude Code Review spend. Cost figures on the Code Review analytics dashboard at claude.ai/analytics/code-review can differ from the organization's invoice. Repository breakdown costs, for instance, are list-price estimates made before discounts or credits, and they cover only reviews that Claude posted on a pull request.